**Q: Any cases saying AI-assisted litigation prep stays protected? Looking at Claude for our litigation team.**

Anthropic's June 2026 guidance on Claude for legal work points to four:

- *Warner v. Gilbarco* (E.D. Mich.)
- *Morgan v. V2X* (D. Colo.)
- *Tate Group Automotive v. Legacy Automotive Capital* (Tex. Bus. Ct.)
- *Assini v. Hayward* (N.Y. Sup. Ct.)

Each court held that litigation preparation done with AI assistance counts as protected work product, and that giving inputs to an AI tool does not waive that protection by itself.

Treat them with care. Not one is an appellate decision, the law in this area is moving quickly, and courts elsewhere may reach a different result. Anthropic's summary is not legal advice, and it encourages anyone making a deployment decision to talk it through with their own counsel.